Model switching, effort changes, budgets and multi-model architectures are the last steps in a Claude API cost reduction. They are tradeoffs, meaning levers that give up intelligence in exchange for lower cost, and each one changes what the model can do. Pushing one too far sacrifices output quality. The free wins, namely prompt caching, input-token hygiene, loop hygiene, output-token hygiene and batch processing, never touch that quality, so they are applied before any tradeoff.